**Q: Non-solicit clause, California governing law. Am I right that the claude-for-legal SaaS review treats it as unenforceable?**

That matches the list in the saas-msa-review skill of Anthropic's claude-for-legal repository. Its jurisdiction delta check, which compares a contract's actual governing law with the team's playbook positions, describes non-solicits and non-competes as unenforceable in California under Bus. & Prof. Code §16600. The same entry says that they are restricted in many EU jurisdictions and enforceable with limitations elsewhere. The item carries the tag `[jurisdiction — verify]`, and like every output of the Commercial Counsel plugin, the finding is a draft for attorney review, not a legal conclusion.